Our Go agent's tool ran with a required field absent. The schema comes from struct tags and `EagerInputStreaming` is on. Is that an SDK bug?

That is how the Go helper behaves. Eager input streaming removes the Claude API's own validation of tool input, and not every SDK helper replaces it. Go's struct tags, Java's annotated classes and Ruby's `BaseTool` all let a missing required field through. TypeScript's `betaTool()` and PHP's `BetaRunnableTool` simply hand `run` whatever was parsed.

For a tool built any of these five ways you have two choices: validate the input inside `run` before doing any work, or leave `eager_input_streaming` off for that tool. Automatic validation comes from TypeScript's `betaZodTool` and from Python's `@beta_tool` on a function with typed parameters.